A shared HTTP helper at a travel booking site has a hard-coded list of status codes to retry, and 500 is on it. When a developer reuses the helper for Claude Platform's Compliance API, the list turns out to be too blunt. For a 500 Internal Server Error from the Compliance API, the status alone does not settle the question. Whether to retry depends on the `x-should-retry` response header, which the client should check before sending the request again. The developer removes 500 from the unconditional list and has the helper read the header first. In Python, with a `requests` response:

```python
if response.status_code == 500:
    should_retry = response.headers.get("x-should-retry")
    request_id = response.headers.get("request-id")
```

The helper bases its decision on `should_retry` and keeps `request_id` for any escalation to support.